Fast mode, thinking type and effort level may not carry over when server-side fallback moves a request to another model. Server-side fallback is the beta Claude Messages API feature that retries a refused request within the same call. If the fallback model lacks the effort level, the thinking type or the fast mode that the request asked for, it uses its own default for that setting. The API returns no error when this substitution happens.